When several operations are related, the advice for Claude Managed Agents custom tools is to put them behind a single tool with an `action` parameter. Alongside that, tool names should be namespaced, descriptions should be very detailed, and what a tool returns should be limited to high-signal output. These four practices apply to client-executed tools defined with `"type":"custom"`, and they come from the `cma-primitives.md` inventory in the `anthropics/launch-your-agent` repository.